A support-software vendor builds an internal viewer where team leads open transcripts of sessions that staff ran on their own computers. Now and then a transcript refuses to load, and the developer has been marking those as lost. The body of the failing 503 reads:

```text
Captured content is temporarily unavailable. Try again shortly.
```

This `overloaded_error` from the Claude Compliance API's local session endpoints means the session's transcript content cannot be returned at this moment. Usually the condition passes, so "lost" is the wrong label. The viewer's fetch code should retry with exponential backoff (1 second at first, doubling up to 60 seconds) and leave its `page` cursor where it was, since the failed request carried no data. One exception exists: in an organization with customer-managed encryption keys, a recurring version of this error can point to an unusable key.